spArxx.io is a connector listed in the Claude marketplace at claude.com/marketplace/plugins/sparxx-io, under the title "Zero-Knowledge Blockchain Timestamping." It lets people timestamp their creative work on the blockchain through Claude or through any AI agent that supports MCP, the open standard Claude uses for secure, authenticated access to tools. The listing sums up the aim in four words plus one: "Prove you made it first."